**An author approved her own change**

Tomás leads a mobile team. He made the Claude Approvals check required in GitHub and enforced its policy, the repository file that says who must approve. Then a pull request merged with only its author's approval, and he suspects a bug.

Claude Approvals allows this under certain policy settings. A seat is an approval slot that someone fills, and these settings can let a pull request merge without human review:

- `seats: 0`
- `seats: 1`, which the author can fill
- a `from` list that admits bots
- a machine user, meaning a user account that a script or an agent drives, which can count as a person
- a `reuse` that keeps seats after a push

His policy had `seats: 1`. To exclude the pull request's known authors, he can write:

```yaml
seats: [{ count: 1, from: [humans, "!pr/authors"] }]
```

A machine user can still fill that seat unless he excludes its login too.